`suggest_patches: later` is a setting of the Claude Security GitHub Action that leaves suggested fixes for security findings to a second job. When a finding needs a new fix, an artifact hands the scan's report to that second job. The artifact is kept for one day, and anyone who can read the repository can download it.

```yaml
suggest_patches: later
```